**Getting a 404 when setting up a Slack channel for Claude Tag. Why?**

Check whether the channel passes the confirmation that runs before setup. With the Claude beta API's Set Up Slack Channel endpoint, `POST /v1/organizations/claude_tag/slack_channels`, Claude's Slack app first confirms three things with Slack: the channel is in the workspace, it is not archived, and it is visible to the app. A channel that fails this confirmation returns 404. An archived channel, a channel outside the workspace, or one that Claude's Slack app cannot see will each produce that status, so go through those three conditions in turn.